**What's the minimal Python request to turn on browser use for Claude, and what name do I give the tool?**

You give it no name at all. Add one entry of type `browser_toolset_20260801`, without a `name` field, to the `tools` array of a Messages API request. With the Python SDK and `claude-opus-5-6`, a supported model:

```python
client = anthropic.Anthropic()

response = client.messages.create(
    model="claude-opus-5-6",
    max_tokens=2048,
    tools=[{"type": "browser_toolset_20260801"}],
    messages=[
        {
            "role": "user",
            "content": "Open example.com/docs and tell me how to get started.",
        }
    ],
)
print(response)
```

The entry enables the browser use tool, which lets Claude work with webpages in a browser that your application runs. Your code then executes the tool calls that appear in the response.